The Model deprecations page on Claude Platform publishes Anthropic's retirement commitments for Claude models. Its address is https://platform.claude.com/docs/en/about-claude/model-deprecations. Claude Sonnet 5.5 shows the form that such a commitment can take: the model will be retired not sooner than September 28, 2027, one year after its release on September 28, 2026. That date marks the earliest possible retirement and does not fix the day on which the model goes away. The same page also gives each model's lifecycle status.